# Worked Example: Reading Claude's Global-MMLU Scores

A developer sees two Spanish figures in Anthropic's multilingual results, 99.6% for Claude Opus 5.6 and 99.2% for Claude Sonnet 5.6, and wants to conclude that Opus 5.6 is the better Spanish model. The figures do not support that inference.

**What each number measures.** Global-MMLU is a version of the MMLU (Massive Multitask Language Understanding) test set extended to 42 languages. Anthropic's scores on it are zero-shot, and each is a percentage of the same model's English score. The 99.6% is relative to Opus 5.6's English result and the 99.2% is relative to Sonnet 5.6's, so the two have different baselines. The table is for comparing languages within one model and not for ranking models.

**How large a gap counts.** Differences below about 1 percentage point fall within measurement noise.

**Valid readings, one model at a time.**

| Model | Lowest non-English score | Highest non-English score | Gap |
| --- | --- | --- | --- |
| Claude Fable 5.2 | Yoruba, 98.5% | Spanish, 99.8% | 1.3 points |
| Claude Opus 5.6 | Yoruba, 97.2% | Spanish, 99.6% | 2.4 points |

Both gaps exceed the noise threshold, so each model retains somewhat less of its English score in Yoruba than in Spanish. By contrast, Opus 5.6's French score of 99.2% sits only 0.4 points under its Spanish score, which is noise.

**Test conditions.** Every score was produced with adaptive thinking at the `max` effort level. Questions that safety classifiers blocked, or that went unanswered, were left out. Those exclusions amount to no more than 1.7 percent of the questions behind any score.